At a five-person design studio, the operations manager, Mei, keeps a spreadsheet of every add-on the team uses with Claude, with a column for the tools each one brings. A colleague has suggested one that builds websites, and Mei needs to fill in its row.

The add-on is B12 Website Generator, a plugin in the Claude marketplace powered by B12. Its listing has a "Tools" heading with a single entry:

```
generate_website
```

Mei copies that name exactly, in lowercase with an underscore, and records the tool count as one. The name `generate_website` matches the plugin's stated purpose, which is to create a website using AI. For the notes column, she adds that creating a website with the B12 plugin requires a project or business name along with a description of the project or business.